**Reading activity fields in the Claude for Government Compliance API**

The Compliance API reports events as named activities, such as `user.role_changed`. Three Claude for Government releases added fields that explain the circumstances of an event.

| Activity | Field | Added in release |
|---|---|---|
| `user.role_changed` | `owner_pinned: true` | 2026.11.13.1 |
| `user.seat_tier_changed` | `by_tenant_admin: true` | 2026.11.12.1 |
| `spend_alert.delivered` | `recipient_scope: tenant_admins` | 2026.11.12.1 |
| `api_key.created` | `scopes` | 2026.11.10.2 |
| `api_key.revoked` | `api_key_id`, `name`, `partial_key_hint` | 2026.11.10.2 |

The `owner_pinned: true` field appears when a Primary Owner or tenant administrator makes a member an Owner although group mappings make that member a User. Owners have no equivalent choice, because the **Users** page doesn't let them choose **Owner** where mappings would undo it.

A `by_tenant_admin: true` value relates to the ability of tenant administrators to change a Primary Owner's seat tier, which isn't available when the organization manages its own billing account. The field is carried when the tenant administrator making the change isn't one of the organization's Primary Owners.

The `recipient_scope: tenant_admins` field shows that a low-credit email went to the tenant's administrators because the organization had no Owner or Primary Owner. The release that added it also made **Primary Owner email** optional in the tenant portal's **Add organization**, where leaving it blank means that tenant administrators manage the new organization.

For API keys, `scopes` states what a newly created key can read, and the three `api_key.revoked` fields state which key was revoked. A revocation by Anthropic has `reason` set to `anthropic_revoke`, with the cause in `detail`.